Kwame trains new hires and wants a few realistic demonstrations of searching across company tools, so that people see when it is worth using.

The README of Anthropic's Enterprise Search plugin illustrates three workflows with made-up examples. The first finds when a decision was made:

```
/enterprise-search:search when did we decide to switch to Postgres?
```

Its sample answer places the decision on March 3 in #infrastructure, with an email on March 4 and a plan update on March 5. The second is catching up after time off, which yields a summary grouped by project, with action items flagged and decisions highlighted:

```
/enterprise-search:digest --weekly
```

The third finds an expert:

```
/enterprise-search:search who knows about our Kubernetes setup?
```

That sample reply names Alex and Priya, based on message history and doc authorship, and links the main runbook.